**How to get your first Claude API access**

A new Claude API account starts with no usable balance. Anthropic offers no free tier for the API, there is no trial you can switch on yourself, and signing up does not grant free credits. Before building anything, pick one of three routes.

**Route 1: buy credits.** Open the Claude Console, the web interface for the Claude API account, and go to the Billing page at `platform.claude.com/spending/billing`. Purchase credits there. The smallest purchase allowed is $5 USD, so a developer who only wants to try a few prompts should plan to spend at least that much up front. Standard accounts can pay with a major credit card.

**Route 2: claim credits from a Claude plan.** Subscribers to Claude Max, Ultra, or Team have monthly API credits included with the plan. If you hold one of those three plans, claim the credits, and you can begin without a separate purchase. Check this before reaching for a card, since the credits are already part of what the plan includes.

**Route 3: ask about an enterprise trial.** An organization that is assessing the Claude API for enterprise use can reach Anthropic's sales team at `claude.com/contact-sales` and ask about a trial. This goes through a conversation with sales, not through a button in the Console.

As a quick check: an independent developer with no Claude subscription takes Route 1, a developer on a Max plan tries Route 2 first, and a company running a formal enterprise evaluation takes Route 3.